Custom timeouts, transports and HTTP clients built with `httpx` need attention when the Anthropic Python SDK goes from `0.x` to v1, as does code that inspects the HTTP objects the SDK hands back. Code that only passes plain values such as `timeout=30.0` likely needs no edit. For the rest, the SDK left the no longer actively maintained `httpx` for its drop-in continuation, `httpx2`, so imports and annotations like `httpx.Response` must be updated to match.

```python
# Before
import httpx

# After
import httpx2 as httpx  # or `import httpx2` and rename the references
```